**`max_tokens` at `xhigh` and `max` effort on Claude Fable 5.1**

The `max_tokens` parameter of a Claude API request to Claude Fable 5.1 sets one limit that covers both the thinking and the reply. When requesting long outputs at `xhigh` or `max` effort, where thinking can run longer, choose a value with space for both parts instead of sizing it to the expected reply alone. If the limit is hit before the reply is complete, the response is cut off.